**Context editing and compaction versus subagents**

Context editing and compaction are server-side Claude API features for long agent loops. Context editing drops content once it is stale, and compaction summarizes older turns that are still relevant but too bulky to keep verbatim. Both assume the work is one continuous thread whose earlier steps might still be needed. A self-contained subtask does not fit that assumption when only its result matters. Such a subtask can be spun off as a subagent, a nested messages loop with its own context that returns only its finding.